The **Draining** status of a customer-owned bucket in Enterprise Frontier Safeguards (EFS, a beta) combines two conditions: at least one workspace used the bucket before, and none uses it now. The status carries a requirement. The organization has to keep the bucket, and it has to keep Anthropic's access to the bucket. The Claude Console shows **Draining** for both Amazon S3 and Google Cloud Storage buckets. For Amazon S3, an Admin API response gives the same state as a `status.type` of `draining`.